**Client-wide versus single-call settings in Anthropic's PHP SDK: same syntax or different?**

The syntax is the same, and only the place where you pass it changes. Build the options with `Anthropic\RequestOptions::with(...)` and hand them over as the named argument `requestOptions:`. Given to `new Client(...)`, they become the default for all requests. Given to a method such as `messages->create`, they configure that one request. Options like `maxRetries`, `timeout` (seconds) and `streamIdleTimeout` (seconds) all work this way.

```php
use Anthropic\Messages\Model;
use Anthropic\RequestOptions;

// Default for every request
$client = new Client(requestOptions: RequestOptions::with(timeout: 20));

// This request only
$result = $client->messages->create(
    maxTokens: 1024,
    messages: [['role' => 'user', 'content' => 'Summarize our release plan']],
    model: Model::CLAUDE_OPUS_5_6,
    requestOptions: RequestOptions::with(timeout: 60),
);
```